**Q: Sorry if this is basic! The Claude API error lists two effort levels, `'high'` and `'low'`, and says effort cannot change. Which one am I supposed to use?**

Use the one that was already active, or turn thinking on. The 400 message reads `output_config.effort '{level}' differs from the '{current}' in effect before it`, so the first name is the level that a message tried to switch to, and the second is the level in force before that message. The error even repeats the second one in its advice: `Use effort '{current}', or enable thinking.`

With thinking off, a per-message effort change to another level isn't allowed. Take that change out and the earlier level stays in effect. If you prefer to turn thinking on, use adaptive thinking: leave out `thinking`, or send `{"type": "adaptive"}`.